**Why don't Claude's pixel coordinates match my file?**

*I asked Claude for pixel coordinates, so they should be pixels in the image I uploaded. Yet on large images the boxes don't line up. Why?*

They are pixels in the image Claude actually processes, which may differ from your file. Before looking at an image, Claude resizes it as needed to fit the model's native resolution, and its coordinates refer to that resized version.

Two fixes exist when you use the Claude API. You can resize the image yourself before uploading, so your copy and Claude's are identical and coordinates map one-to-one; this is the most reliable approach. Or you can upload the original and rescale the returned coordinates back onto it, working from the resized dimensions.